**Platform team minutes: Access Transparency coverage across workspaces**

*Item 1: scope.* Lena recapped that Access Transparency records views by Anthropic personnel of prompt and response content from the Claude Messages API and Claude Code sessions. Coverage also requires a feature eligible for zero data retention (ZDR), a platform listed as covered in the Surface eligibility table, and no applicable exclusion.

*Item 2: why one workspace has records and others may not.* The organization has Enterprise Data Controls, so it never filed a request. With that offering, as with Enterprise Frontier Safeguards, the feature turns on automatically for a workspace once certain steps are taken in it. That behavior holds on Claude Platform, Claude Platform on AWS and Claude Models on Google Cloud (Anthropic managed). Tomás pointed out the consequence: while it is on for only some workspaces, the rest get no records.

*Item 3: covering every workspace.* Organization-level enablement spans all workspaces. It takes a request to the Anthropic account representative, followed by Anthropic's eligibility review.

*Item 4: what organization-level enablement won't change.*
- On Claude Platform (the Claude API), data in customer-owned storage has no Access Transparency record.
- The search team's Amazon Bedrock traffic stays uncovered because the platform is partner-operated. The same is true of Claude Models on Google Cloud (Google managed). Lena warned against confusing it with the Anthropic managed offering.

*Actions.* Tomás contacts the account representative. The search team reviews Amazon Bedrock's own transparency controls.